**How to work on a fund's portfolio with the Private Equity plugin for Claude**

Part of the Private Equity plugin in the Claude marketplace concerns portfolio companies, the businesses a fund has invested in.

**Review performance.** The slash command `/portfolio` reviews portfolio company performance. A request can also be written as a sentence, as in the Portfolio Monitoring example on the plugin's listing: "Build a quarterly portfolio monitoring dashboard for our Fund III companies".

**Look for AI opportunities.** The command `/ai-readiness` scans the portfolio for the highest-leverage AI opportunities. The skill of the same name, ai-readiness, is described more fully: it ingests quarterly updates and financials from multiple portfolio companies, performs that scan and ranks where operating-partner time should be deployed.

**Test returns.** The command `/returns` builds IRR/MOIC sensitivity tables. IRR stands for internal rate of return and MOIC for multiple on invested capital.

**Switch to deal work.** Three more commands relate to transactions. `/dd-checklist` generates a due diligence checklist, `/dd-prep` prepares for a diligence meeting or expert call, and `/ic-memo` drafts an investment committee (IC) memo. The listing's other three example prompts show deal requests in plain language:

- Deal Sourcing: "Source acquisition targets in the healthcare IT space with $20-50M revenue"
- IC Memo: "Draft an investment committee memo for our Series C investment in Acme Corp"
- Due Diligence: "Generate a due diligence checklist for a mid-market manufacturing acquisition"

The sourcing prompt specifies a sector and a revenue range, the memo prompt a funding round and a company, and the diligence prompt a market segment and an industry.